**Briefing: the AccuWeather® plugin for Claude**

*What it is.* AccuWeather® appears among the plugins in the Claude marketplace, where it is offered with an "Add to Claude" option. Its stated purpose is hyper-local forecasts and alerts.

*What the listing claims.* In the listing's own words, AccuWeather® "provides hyper-local weather forecasts with real-time alerts and detailed updates."

*Named features.* For keeping track of both present and coming conditions, the listing points to live radar and to three branded features: RealFeel Shade™ Temperature, RealFeel® and MinuteCast®.

*Tools.* The plugin comes with nine tools, listed under these exact identifiers:

```
widgets-current-claude
widgets-daily-claude
widgets-gov-alert-map-claude
widgets-historical-claude
widgets-hourly-claude
widgets-map-claude
widgets-minutecast-claude
widgets-search-claude
widgets-todayTonightForecast-claude
```

*How features and tools line up.* The two sets of names overlap only in part. Of the three branded features, MinuteCast® alone shows up in an identifier, `widgets-minutecast-claude`. Neither RealFeel® nor RealFeel Shade™ Temperature has a tool named after it. The word "radar" is absent from all nine identifiers, although two of them contain the word "map": `widgets-map-claude` and `widgets-gov-alert-map-claude`. The second of those is also the only identifier that includes "alert," the word that makes up half of the plugin's stated purpose.